Wen's team reviews code in an internal tool rather than on GitHub's website. Whenever she follows a pull request link in Claude Code, she lands on github.com, copies the PR number and searches for it in the review tool.

The `prUrlTemplate` setting in Claude Code removes that detour. It points PR links at an internal code-review tool instead of github.com.

Any settings file can hold the key. Wen could set it for herself in `~/.claude/settings.json`, the user file, or in `.claude/settings.local.json`, the local file. It is equally valid in `.claude/settings.json`, the project file, and an administrator can include it in the managed settings that the organization deploys. Since her whole team uses the same review tool, Wen puts it in the project file.